# Worked Example: Adding a Deadline with `/deadlines --add`

Suppose a student at a law school clinic uses the legal-clinic plugin from Anthropic's claude-for-legal repository and needs to log a response date arising from a court order served 2026-04-20. The student runs:

```
/deadlines --add
```

**Inputs.** The skill collects the case ID and name, the practice area, a one-line description of what is due, the due date (with time and timezone if applicable) and the owner student. It asks for a type, chosen from filing, hearing, statute-of-limitations, discovery, cure-period, response, notice or other; here the student picks response. It also records where the deadline came from, which in this case is the court order. The student does not invent an identifier, because the skill generates an `id` slug shaped `[case]-[short-desc]-[YYYY-MM]`. Had `/client-intake`, `/draft` or `/status` surfaced this deadline, it should have been handed off with the fields pre-populated for the student to confirm and add.

**Duplicate check.** If an entry with the same case_id, type and due_date already exists, the skill flags a likely duplicate and asks before adding.

**The date.** Claude is instructed neither to compute nor to verify the due date; that work stays with the student and supervisor. A student who has not done the math yet can enter a placeholder, which is written without any range check:

```
due: [VERIFY]
```

Given a concrete date, the skill applies a "sanity band", a rough comparison with the triggering-event date plus the typical range for that deadline type. A date inside the range is written without comment. A date materially outside it stops the write, and the student is asked to re-check against the cited rule and the jurisdiction's computation-of-time rule. If the student confirms the date is right because of a local rule exception, atypical triggering event, tolling or waiver, the entry goes in as-is.